### Catching status line errors before configuring the script

Errors and hangs are best found before a script is added to the `statusLine` setting in Claude Code, because a script that fails blanks the bar and a slow one stops it from updating. Run the script by itself first and feed it JSON on stdin that resembles the session data Claude Code sends. That stand-in data is called mock input, and the command below supplies a model name, directory, context percentage and session ID:

```bash
echo '{"model":{"display_name":"Opus"},"workspace":{"current_dir":"/home/user/project"},"context_window":{"used_percentage":25},"session_id":"test-session-abc"}' | ./statusline.sh
```